For an agent with heavy tool use, two numbers describe one round of server-side clearing on the Claude API: how many tool uses were affected and how many input tokens were freed. The context editing beta puts both in a single response object, such as `{"type": "clear_tool_uses_20250919", "cleared_tool_uses": 8, "cleared_input_tokens": 50000}`, which records eight tool uses and 50,000 tokens. This object is the tool result clearing entry of `context_management.applied_edits`.